The WeTransfer plugin for Claude is described in its marketplace listing as a way to "Send large files without bloating the conversation". That line appears among the things a user can do with the plugin, next to sharing files through a download link and emailing a transfer to recipients.